The outreach-composer skill's gotchas file, part of Anthropic's Small Business plugin, singles out sending to inferred addresses at volume as the most damaging failure on its list. An inferred address is one that was pattern-guessed and not verified. Bounces at volume get the sending domain flagged, which degrades the owner's real customer email for months. The owner has no way to see it coming, and, in the file's words, "nobody connects it back to an outreach batch from July."